**Q: Is the domain allowlist in sandbox-runtime airtight? Does its proxy look inside HTTPS?**

By default it does not look inside. The built-in proxy of Anthropic's sandbox-runtime, used to isolate Claude Code and Agent SDK agents, checks the allowlist against the hostname that the client supplies. It neither terminates nor inspects encrypted traffic. As a result, code inside the sandbox can potentially get to hosts that aren't on the list through domain fronting or a similar technique. Where your threat model demands a firmer guarantee, switch to a TLS-terminating proxy that inspects the traffic passing through it.